**Rerunning `/eval-builder` after a bug fix**

`/eval-builder` (public beta, Claude Code v2.1.346 or later) reuses your saved test set each time you run it again, and it can add to that set. The test set is the list of past pull requests on which `/code-review` is evaluated. Once you have fixed another bug, start the command at the Claude Code prompt from your repository root:

```text
/eval-builder
```

Then ask Claude to add the pull request that introduced the bug, and the set grows by one more case.